**Q: What tabs will I get if Claude builds a data pack with the datapack-builder skill?**

The datapack-builder skill, part of the Investment Banking plugin in Anthropic's financial-services GitHub repository, tells Claude to build a data pack (a standardized Excel workbook for investment committee review) with eight tabs, unless it is explicitly instructed otherwise:

1. Executive Summary
2. Historical Financials (Income Statement)
3. Balance Sheet
4. Cash Flow Statement
5. Operating Metrics
6. Property/Segment Performance (if applicable)
7. Market Analysis
8. Investment Highlights

Only the sixth tab carries a condition, since it appears when it applies to the company. The eight-tab layout is the default, so a different structure takes an explicit instruction.